Assigning a division in Zoom is a POST to `/divisions/{divisionId}/users`, with the operation ID `assigndivisionMember`, spelled with a lowercase "d". GET on that path, `listDivisionMembers`, lists the division's members. Creating a division uses POST `/divisions` and listing uses GET `/divisions`, while GET, PATCH and DELETE on `/divisions/{divisionId}` read, update and delete one. These seven operations form the Divisions tag of the Zoom Users API in the reference kept by the Zoom plugin in anthropics/knowledge-work-plugins.